# Worked example: GitHub Actions deploys acting as a Claude Platform service account

A team deploys from the main branch of `my-org/my-repo` with GitHub Actions and wants those jobs to act as a service account, the non-human identity used in Workload Identity Federation (WIF). GitHub Actions is already registered as a federation issuer (an OIDC identity provider, `fdis_...`), and the service account (`svac_...`) exists. The remaining piece is a federation rule (`fdrl_...`), which ties the issuer to the service account so that JWTs meeting the rule's match conditions can mint tokens acting as that account.

**Credential.** The WIF endpoints of the Admin API refuse Admin API keys on both reads and writes. The call needs an OAuth token with the `org:admin` scope, which the Python SDK sends from `ANTHROPIC_AUTH_TOKEN`.

**The call in Python:**

```python
client = anthropic.Anthropic()

rule = client.organization.federation.rules.create(
    name="gha-deploy",
    issuer_id="fdis_01ABCDEFabcdef0123456789XY",
    match={
        "subject_prefix": "repo:my-org/my-repo:ref:refs/heads/main",
        "claims": {"repository_owner": "my-org"},
    },
    target={
        "type": "service_account",
        "service_account_id": "svac_01ABCDEFabcdef0123456789XY",
    },
    workspace_id="wrkspc_01JwQvzr7rXLA5AGx3HKfFUJ",
    oauth_scope="workspace:developer",
    token_lifetime_seconds=600,
)

print(f"id: {rule.id}")
print(f"name: {rule.name}")
```

**Why these values work.** The `match` object holds a `subject_prefix` naming the repository's main branch and a `repository_owner` claim. The name `gha-deploy` uses only lowercase letters and a hyphen, so it satisfies `^[a-z0-9-]+$`. It falls within the allowed 1 to 255 characters, and no other rule in the organization may already hold it.

The scope matters as well. A caller authenticated with OAuth may create or modify a rule only when `oauth_scope` is `workspace:developer` or `workspace:inference`. Had the team wanted `workspace:manage_tunnels` or `org:admin`, the rule would have to be made in the Claude Console.